**Worked Example: Recording a Decision Reached in a Private MCP Channel**

Suppose two Model Context Protocol (MCP) maintainers, Ana and Ravi, use a private Discord channel to coordinate on a broken release build that needs an immediate, focused response. This scenario is hypothetical. It applies the rules of SEP-994, the community communication document created on 2025-07-17.

**Step 1: Check that privacy was allowed.** Private channels are exceptions, reserved for security incidents (CVEs, protocol vulnerabilities), people matters (maintainer discussions, code of conduct) and coordination requiring an immediate focused response. The urgent build problem fits the third category.

**Step 2: Check whether a public record is needed.** It is. The maintainers made a technical decision, and every technical or governance decision must be documented publicly in GitHub.

**Step 3: Pick the location.** Technical decisions are recorded in GitHub Issues and SEPs, the project's numbered design documents. Governance decisions use the same two places. A specification change would go in the changelog on the MCP website, and a process change would go in the community documentation. The maintainers open an Issue.

**Step 4: Cover all five parts of decision documentation.**

- *Decision makers:* Ana and Ravi.
- *Background context and motivation:* The release build started failing after a recent change.
- *Options considered:* Revert the change, or patch it in place.
- *Rationale for the chosen approach:* Reverting restores a working build sooner.
- *Implementation steps:* Revert the change, rerun the build, and then rework the change separately.